**The `error` object in Claude for Government Analytics API responses**

`error` is the object inside the JSON body that the Claude for Government Analytics API returns when a request fails. This beta API, which reports token usage and estimated cost, puts a `message` in that object. The object can also have a `code`, such as `beta_header_required` or `query_too_large`, and a `request_id`. The `request_id` is there to give to your Anthropic representative.